`kubectl create secret generic` supplies the two Secrets for an MCP tunnel installed without programmatic access (research preview on Claude Platform). The namespace comes first, using a command that changes nothing if `mcp-tunnel` already exists. The token Secret takes the tunnel token as a literal, and the certificate Secret takes the server certificate and key from files.

```bash
kubectl create namespace mcp-tunnel --dry-run=client -o yaml | kubectl apply -f -
kubectl -n mcp-tunnel create secret generic mcp-tunnel-token \
  --from-literal=tunnel-token='eyJ...'
kubectl -n mcp-tunnel create secret generic mcp-tunnel-cert \
  --from-file=tls.crt=data/tls.crt \
  --from-file=tls.key=data/tls.key
```